`my-plugin:security-reviewer` is the name Claude Code gives a subagent whose frontmatter says `name: security-reviewer` when it ships in a plugin called `my-plugin`. A subagent is a separate assistant, defined by a Markdown file under the plugin's `agents/` folder, that Claude can delegate work to. The user can invoke this one with an `@agent-` mention that includes the plugin prefix:

```text
@agent-my-plugin:security-reviewer
```